The response of the Claude API's Delete chat compliance endpoint, `DELETE /v1/compliance/apps/chats/{claude_chat_id}`, includes the fields `claude_chat_id` and `type`. In `claude_chat_id`, a string, the API gives the ID of the Claude chat that was deleted. The `type` field is optional and holds a constant string confirming the deletion; its default value is `claude_chat_deleted`.